**Keeping sandbox write protection intact during cleanup in Claude Code**

An empty read-only placeholder in your project may still be actively protecting a path from writes by a running Claude Code sandbox (Linux and WSL2, filesystem isolation on). Cleanup therefore begins with closing sessions. Look for any that run in the project or one of its worktrees, any that added the project as a working directory, background sessions, and those whose `/status` displayed the warning. Commands they left running must finish too. Only then should you remove the files listed under `Sandbox mask files left behind at write-deny paths`.